The AI meeting assistant is a production architecture described in the Zoom plugin's `meeting-sdk/linux` skill for bots built on the Zoom Meeting SDK for Linux. Its pipeline starts with joining the meeting and transcribing it in real time. AI analysis comes next, followed by the extraction of action items, and the final step generates a summary.

```
Join Meeting → Real-time Transcription → AI Analysis → 
Extract Action Items → Generate Summary
```